Two sisters compare phones. Dana, in Ohio, asks Claude about her sleep trends and gets a chart. Erin, who lives in Dublin and also uses Claude on Android, can't get anything similar and suspects a bug.

The difference comes from eligibility. Claude's health features on Android read data from Health Connect, Android's centralized platform for health and fitness data. They are in beta and carry these conditions:

- **Plan:** Pro, Max or Ultra only.
- **Device:** Android 14 or later, with Health Connect.
- **Region:** currently limited to users in the US.

All three must hold. Even with a Pro plan and Android 14, Erin is outside the US, so the health features aren't available to her for now. For Dana, Claude can read health data but can't write or modify it, and Claude is not a medical device and cannot provide medical guidance.